# Study Notes: "Invalid" and "Duplicate" Codes in Zoom RTMS

Zoom RTMS's RTMS_STATUS_CODE enum begins with STATUS_OK (0) for success. These notes cover three groups of failure codes from the data-types reference in the partner-built Zoom plugin for Claude.

## General validity, 1–7

1. STATUS_INVALID_MESSAGE_TYPE
2. STATUS_INVALID_RTMS_STREAM_ID
3. STATUS_INVALID_SIGNATURE
4. STATUS_INVALID_PAYLOAD
5. STATUS_INVALID_EVENTS (the event list)
6. STATUS_INVALID_EVENT_TYPE
7. STATUS_INVALID_MEDIA_TYPE

## Connections that already exist

A duplicate signaling connection is code 8, STATUS_DUPLICATE_SIGNAL_REQUEST. Media data connections have two codes: 15, STATUS_MEDIA_DATA_ALL_CONNECTION_EXIST, when all of them already exist, and 16, STATUS_DUPLICATE_MEDIA_DATA_CONNECTION, for a duplicate one.

## Media parameters, 17–39

STATUS_INVALID_MEDIA_PARAMS (17) is the general code. The codes after it identify the media type and what is invalid. Deskshare is the name these codes use for screen share.

| Invalid item | Audio | Video | Deskshare | Transcript | Chat |
|---|---|---|---|---|---|
| Params | 18 | 25 | 31 | 36 | 38 |
| Content type | 19 | 26 | 32 | 37 | 39 |
| Sample rate | 20 | | | | |
| Channel count | 21 | | | | |
| Codec | 22 | 27 | 33 | | |
| Resolution | | 28 | 34 | | |
| Data option | 23 | 29 | | | |
| Send rate | 24 | | | | |
| FPS | | 30 | 35 | | |

Audio has the most codes, seven, followed by video with six and deskshare with five. Video and deskshare differ by one row: only video has a data option code. Reading the table in practice, code 20 is STATUS_INVALID_MEDIA_AUDIO_SAMPLE_RATE and code 34 is STATUS_INVALID_MEDIA_DESKSHARE_RESOLUTION.